**Two customer accounts of Claude Opus 5.5: Ramp and Walleye Capital**

Anthropic quoted two practitioners in its November 12, 2026 article on Claude Opus 5.5 for knowledge work.

**Ramp: writing.** Staff software engineer John Ruelas said: "It writes like a good colleague, and follows our writing rules. A design spec came out usable with very minimal edits, and when it rewrote one of our prompts I preferred its version to my own." His remarks line up with Anthropic's description of Opus 5.5 as a model that follows instructions precisely, stays in scope, obeys the writing rules supplied to it, puts the most important information first, and uses less jargon than earlier models.

**Walleye Capital: catching an error.** Frank Corrao leads central equity quant research engineering at this investment firm. He said that at higher effort settings, where the model thinks longer, Opus 5.5 "detected that the minute indexing in our own instructions was off by one and corrected for it, noting that this would cost it points with the grader." Corrao added that the model was right, and that none the firm had tested had previously caught and acted on the error.

Anthropic also says that on longer tasks Opus 5.5 reports plainly what it did, what it found, and what it needs from the user. That makes its work easier to check, which Anthropic counts as a safety benefit as well as a practical one.

The same article lists four starter tasks for Opus 5.5. One is asking for a finished spreadsheet or document instead of an outline, which more often than not arrives in one pass. Another is having it check long plans, reports, or decks for mistakes such as a chart that doesn't match its source data. The remaining two are writing up an open research question as a memo, report, or deck, and visual work such as prototyping an interface, building a website, or illustrating a concept.